**Three scattered instructions that arrive as one**

Consider an OpenAI SDK chat with a `system` message at the start, a `developer` message after the second turn and another `system` message near the end. Through the OpenAI SDK compatibility layer, Claude receives the three as one concatenated string in its top-level `system` field, whatever their original placement. Introducing an instruction at a chosen later point takes the native Claude API's mid-conversation system messages. The compatibility layer's move of these messages to the top is known as hoisting.